**`--judge-model` in `claude plugin eval`**

The `--judge-model` flag of Claude Code's `claude plugin eval` command selects the judge, which is the model that gives verdicts for `llm` and `baseline` graders. It accepts `sonnet` or a full model ID. Without the flag, the judge is whichever model Claude Code uses for background tasks.

```bash
claude plugin eval . --judge-model sonnet
```